Ctrl+C is a reflex. When an agent repricing used textbooks began applying the wrong discount, its developer hit those keys, got her shell prompt back, and assumed the work had halted. The prices kept changing.

In the terminal view of `ant beta:sessions connect` (`ant` CLI 1.32.0 or later), Ctrl+C only detaches the terminal. The Claude Managed Agents session keeps running. Ctrl+D on an empty input line detaches in the same way. The key that interrupts a running agent is Esc, which sends a `user.interrupt` event.

To recover, she connects again:

```bash
ant beta:sessions connect sesn_011CZkZAtmR3yMPDzynEDxu7
```

Reconnecting loads the session's full history, so she can read what the agent did while she was detached. She presses Esc to interrupt it and then types the correct discount as a new message.